# From setup to teardown: Zoom Workspaces scopes in sequence

This walkthrough follows one office location through an example life cycle, naming the granular OAuth scope (the permission string for an endpoint) at each stage. The scopes are those in the granular-scopes reference of the Zoom plugin's OAuth skill, in Anthropic's knowledge-work-plugins repository.

1. **Map the floor.** Adding or updating a floor map takes `workspace:write:location`, and retrieving it takes `workspace:read:location`. Both have `:admin` variants.
2. **Create workspaces.** Creation is admin-only with `workspace:write:workspace:admin`, as are later updates with `workspace:update:workspace:admin`. Listing workspaces, getting one, or listing additional information with a time range takes `workspace:read:list_workspaces` or its `:admin` form.
3. **Record assets.** Every asset scope is admin-only: `workspace:write:asset:admin` creates, `workspace:read:asset:admin` gets one or all, and `workspace:update:asset:admin` edits.
4. **Assign desks.** Setting an assignment takes `workspace:write:assignment:admin`, and a QR code takes `workspace:read:qr:admin`. Reading an assignment takes `workspace:read:assignment`, plain or `:admin`.
5. **Take bookings.** Reservations are created, updated and deleted with `workspace:write:reservation`, `workspace:update:reservation` and `workspace:delete:reservation`. Fetching by reservationId takes `workspace:read:reservation`, a workspace's list takes `workspace:read:list_reservations`, and check in/out takes `workspace:write:events`. All six have `:admin` variants, but a user's reservations list only `workspace:read:list_reservations:admin`.
6. **Review use.** Hot desk usage for a location takes `workspace:read:usage` or its `:admin` form.
7. **Remove things.** Assignments, assets and workspaces are deleted with `workspace:delete:assignment:admin`, `workspace:delete:asset:admin` and `workspace:delete:workspace:admin`. Deleting the floor map reuses `workspace:write:location` or its `:admin` variant.